**Price difference after upgrading from Claude Mythos 5**

Per million tokens, input drops from $10 USD to $8 USD, output from $50 USD to $40 USD, and prompt cache reads from $1 USD to $0.20 USD. A request mix of one million input tokens and one million output tokens would go from $60 USD to $48 USD. The higher figures belong to Claude Mythos 5 and the lower ones to Claude Mythos 5.2. The cache read rates are specific to these models, since that price differs by model.